An organization-scoped Developer API key on Claude Platform is a key whose scope is the organization instead of a single workspace. With such a key, you choose the workspace by sending a workspace ID header on each Claude API request. The alternative is a workspace-scoped key, which is tied to one workspace and can access only the resources within it.